To cut off Claude's access to code after a hackathon, a developer at a ticket-resale marketplace emptied everything that the team's Slack setup had been granted. She then checked the result with the Python SDK:

```python
client = anthropic.Anthropic()

result = client.beta.organization.claude_tag.bundles.repositories.retrieve(
    "capp_011CZkZjLP1cWxj5EtMmdgbq"
)

print(result.repositories)
print(result.read_only_repositories)
```

Both came back empty, and she was about to mark the job as finished.

Two empty lists don't prove that much. A Claude Tag Bundle grants Claude GitHub access wherever it is attached in Slack, and `repositories` (write access) and `read_only_repositories` (read only) don't show all of it. With both lists empty, the Bundle can still hold access that they leave out, such as access to a personal account's repositories. Her ticket should say that the lists were cleared, not that all access is gone. The Claude Tag API is in beta and available to Claude Enterprise organizations only.